A contractor at a hospice software vendor can still code with Claude after the company applied its health-data setting. His manager takes that as proof that the setting is active on his laptop.

A working session proves nothing here. The HIPAA configuration takes effect in Claude Code only in sessions where the developer signs in with a Claude Enterprise account and Claude Code connects directly to the Claude API. On any other connection, developers can keep using Claude Code, but it doesn't apply the configuration.

To check, the contractor opens a terminal, runs `claude`, and enters `/status`. On the **Status** tab, `Login method` should read `Claude Enterprise account` and `Organization` should show the company. An `API provider` line means a cloud provider or Claude apps gateway is in use, and an `Anthropic base URL` line means `ANTHROPIC_BASE_URL` is set; neither connection is eligible.